Sunday night's backup is going back into a genealogy site's self-hosted Claude Managed Agents deployment, and the developer has started archiving every session's family-tree drafts by hand. In a restore, only sessions created since the backup risk losing their `/workspace` files, so creation times narrow the job.

On Kubernetes, this command prints each sandbox's `.metadata.creationTimestamp` beside its session. Put the environment's namespace after `-n`, and on Google Kubernetes Engine write `sandboxes` in place of `sandboxclaims`:

```bash
kubectl -n cma get sandboxclaims -o 'custom-columns=NAME:.metadata.name,SESSION:.metadata.labels.anthropic\.com/session-id,SANDBOX:.status.sandbox.name,CREATED:.metadata.creationTimestamp'
```

With Docker Compose, `docker volume inspect <name>` shows when a session's volume was created. Entries dated after Sunday night belong on the rescue list, and each should be saved to its own `.tar` file before the sandboxes start.